# Local setup sequence for the Slack × Claude Managed Agents bridge

The `claude-quickstarts` Slack bridge is set up in this order for local development. Below, `<url>` is the public tunnel URL.

**Step 1, tunnel.** Run `ngrok http 3000` and note the URL. Setting it as `BASE_URL` in `.env` is optional and makes the startup log print the two full webhook URLs.

**Step 2, agent and environment.**

```bash
ant auth login   # or export ANTHROPIC_API_KEY
ant apply agents environments
cp .env.example .env
```

`ant apply` creates both resources and writes their IDs to `claude-lock.json`, which the bridge reads at startup. Those IDs do not need pasting into `.env`, which is for the Slack secrets.

**Step 3, bot token.** Under OAuth & Permissions, add the Bot Token Scopes `app_mentions:read` and `chat:write`, plus `im:history` for DMs. Click Install to Workspace and copy the `xoxb-…` token to `SLACK_BOT_TOKEN`.

**Step 4, signing secret.** Copy the Signing Secret from Basic Information to `SLACK_SIGNING_SECRET`.

**Step 5, Anthropic webhook.** In Claude Console, open Manage → Webhooks, register `<url>/managed-agents/webhook`, subscribe to `session.status_idled` and `session.status_terminated`, and copy the `whsec_…` key to `ANTHROPIC_WEBHOOK_SIGNING_KEY`. Use the same workspace as your Anthropic credentials.

**Step 6, server.** Run `bun run dev`. It must be up before step 7.

**Step 7, event subscriptions.** Turn Event Subscriptions on, enter `<url>/slack/events` as the Request URL, wait for it to verify, and add the bot event `app_mention`. For DMs, also add `message.im` and turn on App Home → Messages Tab. Save Changes and reinstall if prompted.

**Step 8, test.** Run `/invite @your-bot` in a channel, then send `@your-bot hello`. Without the invite, `chat.postMessage` fails with `not_in_channel`.